Before letting Claude push fixes to any pull requests, Kwame, an Owner of his nonprofit's Claude organization, wants a ceiling on the monthly bill. He looks through the usage settings and finds no line for it.

The line is missing because PR Steward, the feature that addresses review feedback and attempts to fix failing checks and merge conflicts, hasn't been turned on yet. Its row appears only after PR Steward is first turned on. After that, Kwame changes PR Steward's monthly limit in **Organization settings > Usage**, under **Services**, in the **PR Steward** row.

Limits for a single repository live in a different place. To rein in the busy donations app, he opens **Organization settings > Claude Ship** and clicks **Edit** beside that repository. The dialog is where he changes both its spend cap, at which PR Steward stops on a pull request, and its monthly spend limit.